Microsoft 365 is a plugin listed on the Claude marketplace at claude.com/marketplace/plugins/microsoft-365. It gives users access to four Microsoft services from within Claude: SharePoint, OneDrive, Outlook, and Teams. The listing carries an "Add to Claude" link, and its tagline names the same four services as the ones a user can reach directly in Claude.